**Our pilot channel includes a couple of contractors on Slack guest accounts. I enabled Claude there and it does nothing. What else is required?**

The guests are the reason. By default, Claude Tag is off in any channel that includes a Slack guest, so turning on **Enable Claude Tag in this channel** isn't enough. Open the channel's page under **Claude's access > Channels**, go to the **Advanced** tab, and set **How should Claude work in channels with guests** to **Full access** or **Channel only**.

The same extra step applies when a chosen channel is a Slack Connect channel, one shared with another company: set that option to **Channel only** or **Full access** on the channel page's **Advanced** tab.